An indie game studio's assistant has long had a custom tool called `browser`, which lists sprites and sound files in the team's asset library. Now the studio wants Claude to read engine forums on the web too, adds `{ "type": "browser_toolset_20260801" }` to `tools`, and gets `invalid_request_error`.

The clash is over the name. With the browser use tool, the Claude API rejects a request whose `tools` array also contains another tool named `browser`, even if that tool has nothing to do with webpages. The toolset entry accepts no `name` field, so the custom tool is the one to rename, for example to `asset_library`.

A second `browser_toolset_20260801` entry fails in the same way. If the studio wants several forums open together, one entry covers it, since the toolset includes the tab members `new_tab`, `switch_tab`, `close_tab` and `list_tabs`.